# Worked example: one pull request under PR Steward

Maya's organization is on a Team plan and uses PR Steward, the agent for open GitHub pull requests that is in public beta on Team and Enterprise plans. Her repository is set to **On**, with drafts not included.

**The start.** Maya has write access and works on a draft. She marks it as ready for review, and PR Steward starts. Opening or reopening a non-draft pull request would have started it too, as would the next push to an open pull request that it hadn't started on before.

**A failing check.** A test fails because of a function that Maya changed. PR Steward picks up the failure on GitHub, works on it in a cloud session, and pushes a commit to the pull request. It attempted this fix because the cause lay in code that the pull request touches.

**A merge conflict.** A teammate's change lands on the base branch and conflicts with Maya's. PR Steward attempts to merge the base branch in and resolve the conflicts.

**Two review comments.** Daniel asks for a variable to be renamed. The request is small and specific, so PR Steward attempts the change and replies to the comment. Daniel also suggests restructuring the module. For a large request or one about the design, the agent can reply without pushing, and here it does.

**The Claude Approvals check.** This check is first waiting on open Code Review findings. A commit can fix those, so PR Steward works on them. Later the check waits only for people's approvals, and PR Steward leaves it alone. Maya keeps in mind that the check can ask for approvals again after PR Steward pushes.